# How to delete Claude Tag data from a channel or a workspace

Claude Tag, which is Claude working in Slack, retains channel memory and session transcripts. Deleting a memory file leaves transcripts in place, and no control deletes the transcript of a single thread. Since deletion is this coarse, treat what Claude can reach as the boundary to design. Two controls do delete data.

## To clear one channel

1. Open the channel's page in the Claude Tag admin settings.
2. Open the ⋯ menu and choose `Remove this scope`, if the menu lists it.

That channel's transcripts, memory, routines and published artifacts are deleted. What its sessions left elsewhere survives, namely notes saved to shared workspace memory and transcripts in other channels.

## To clear a whole workspace

1. Have an Owner do this, because disconnecting a workspace is Owner-only.
2. Go to the Slack page's General tab and find Connected workspaces.
3. Use the Disconnect control.

Disconnecting is the largest deletion control. It deletes the workspace's sessions and transcripts, memory, channel routines, published artifacts, scopes and members' account links. It also covers the shared workspace notes and other channels' transcripts that removing a scope leaves behind.

## What neither control reaches

| Item | Remove a channel's scope | Disconnect the workspace |
|---|---|---|
| That channel's transcripts and memory | Deleted | Deleted |
| Notes in shared workspace memory | Kept | Deleted |
| Transcripts in other channels | Kept | Deleted |
| Pages, tickets and pull requests in connected tools | Kept | Kept |

Pages, tickets and pull requests that Claude Tag created live in the connected tools, so you clean them up there yourself.